**A teammate told me every Create External Key call includes a workspace ID header, whatever the platform. True?**

Not in Anthropic's example requests. The beta Create External Key endpoint (`POST /v1/organizations/external_keys`) creates an organization-scoped CMEK config for a KMS key, and only the Claude Platform on AWS example identifies a workspace. It does so with this header:

```bash
-H "anthropic-workspace-id: $ANTHROPIC_AWS_WORKSPACE_ID"
```

The example for `api.anthropic.com` doesn't send `anthropic-workspace-id`, and neither does the example for Google Cloud (Anthropic managed). On AWS, the header sits beside the SigV4 signing options and the `x-amz-security-token` header in a request to `https://aws-external-anthropic.$AWS_REGION.api.aws/v1/organizations/external_keys`.